**A tenfold rise in commits and the check that followed**

A roughly tenfold increase in commit and pull request volume led one South African bank to put an AI check ahead of human code review. Each commit now goes to Claude first, before a senior engineer sees it, and at least half are returned because they miss the bank's quality bar. The bank is Capitec, which serves over 26 million clients, and these figures come from Anthropic's customer story about how Capitec uses Claude.